**`strict: true` and streamed input: what client code must support**

A tool defined with `strict: true` in the Claude API has no single streaming rhythm for its input. The input may come one parameter at a time, or it may come all at once when the call ends. Client code should be prepared for either. The `tool_use` block itself starts when the first input for the call is ready, so the moment it shows up depends on which delivery pattern is in effect.